Two architects at the same firm want Claude to search their project files in SharePoint. Lena owns the studio's Claude Team organization, while Marc uses his own Pro plan. Both need the Microsoft 365 connector, but they start in different places.

On Team and Enterprise plans, a Claude organization Owner enables the connector first. Lena signs in to Claude, opens Organization settings > Connectors, clicks "+ Add" at the top of the page, then "All available," finds Microsoft 365, and clicks "Add to your team." Members then connect individually.

Free, Pro, Max, and Ultra plans skip that step. Marc goes to Customize > Connectors, finds Microsoft 365, clicks "Connect," and chooses "Work or school account" if asked. For either of them, a Microsoft Entra Global Administrator must also have granted the tenant's one-time consent before a work account can connect.